HTTP 429 on a Messages API request with the beta advisor tool is how a rate limit on the executor model, the model running the task, shows up: the whole request fails. A rate limit on the advisor model, the one consulted for guidance, is softer. It appears only as `error_code: "too_many_requests"` inside the tool result. Advisor calls draw on the same per-model rate-limit bucket as direct calls to that advisor model.